Hana runs a two-person web shop on a Pro plan. Most of what she hands Claude is routine: renaming config keys, fixing typos, bumping a dependency. She keeps running out of usage by mid-afternoon and wants the same kind of work to cost less.

Her work runs in a Claude Code project, the public-beta feature where Claude starts a thread, a full session, for each task. Projects reach usage limits sooner than a single session does, especially on Pro. For work that doesn't need the largest model, Hana can choose a smaller model or a lower effort level for threads. She can also write in the project conversation, "Run fewer threads at a time," or "Answer small questions yourself instead of starting a thread." Afterward, **Usage** in **Project settings** shows token use by thread.